Wen, a data engineer at a university on Claude Enterprise, tries to show how many chemistry staff are entitled to Claude Science. He filters his request to the chemistry group and gets null where he expected a number.

His call is Get Activity Summaries, `GET /v1/organizations/analytics/summaries`, with `filter[]=rbac_group_id:{id}` limiting results to one RBAC (role-based access control) group. The field `science_entitled_user_count`, which counts users holding a Claude Science seat entitlement at the daily snapshot, is null on any group-scoped response. Entitlement is org-wide and has no per-group analogue, so this field cannot give him a chemistry-only total. Dropping the filter returns the figure for the whole organization.

A second case looks different: while the per-product breakdown is not enabled for the organization, `science_entitled_user_count` is missing from the response altogether. Wen's pipeline should cope with both. The key he uses needs the `read:analytics` scope.